Someone who is stuck on a concept can have Claude look for the root of the confusion and teach from there. With Claude Opus 5.5, the work starts by charting the parts that the person already grasps. It then isolates the one mistaken belief lying beneath the trouble and shapes personalized learning material around it. Claude Academy describes this as a personal task in Claude that takes 20 minutes, under the title "Map your understanding and build lessons from the gaps."